**Migration note: switching a Python Claude client from `create` to `stream`**

A team that wants longer answers from `claude-opus-5-6` eventually meets a limit in the Anthropic Python SDK. Once `max_tokens` goes above roughly 21k, the SDK requires streaming. A non-streaming call with `max_tokens=20000` stays under that line, and anything much larger means moving to `client.messages.stream(...)`.

The move changes where `stop_reason` is found. This Messages API field tells the application why Claude stopped generating. A non-streaming call exposes it as `response.stop_reason`, while a stream delivers a series of events, of which only one type carries the value.

| Event | `stop_reason` |
| --- | --- |
| `message_start` (the first event) | `null` |
| `message_delta` | Provided |
| Any other event | Not provided |

A port that reads the field from `message_start` always sees `null` and cannot tell a finished answer from a truncated one. The working version iterates over the events inside a `with` block and waits for `message_delta`:

```python
client = anthropic.Anthropic()

with client.messages.stream(
    model="claude-opus-5-6",
    max_tokens=1024,
    messages=[{"role": "user", "content": "Outline a history of cartography."}],
) as stream:
    for event in stream:
        if event.type == "message_delta":
            stop_reason = event.delta.stop_reason
            if stop_reason:
                print(f"Stream ended with: {stop_reason}")
```

The `if stop_reason:` line makes sure that the code acts only once a value is present.

Keep the existing error handling during the migration. A stop reason belongs to a successful response, whereas a 4xx or 5xx HTTP status means that the request failed. Checking `event.delta.stop_reason` does not replace code that handles a 429 rate limit or a 500 server error.